**Q: `Request timed out` in Claude Code. Server problem or my network?**

Read the rest of the message, because the wording decides it. By default, the Claude Code error reference treats `Request timed out` as a server error, and the server errors guidance is the place to look for recovery steps.

The exception is when the message mentions your internet connection. In that case it counts as a network error, and you should follow the network guidance on the same page, code.claude.com/docs/en/errors. Before you troubleshoot anything, check whether the timeout text says something about your connection.